The board meets on Thursday, and Hannah, founder of a meal-kit startup, expects two questions: how do rivals present themselves compared with us, and how did our marketing do this quarter?

Anthropic's Marketing plugin has a separate slash command for each. For the first question she uses `/competitive-brief`, which researches competitors and generates a positioning and messaging comparison. For the second she uses `/performance-report`, which builds a marketing performance report with key metrics, trends and optimization recommendations.

The two commands look in opposite directions. `/competitive-brief` looks outward at other companies and how their positioning and messages compare, while `/performance-report` looks at marketing results and suggests what to optimize. Both belong to the plugin published in the GitHub repository anthropics/knowledge-work-plugins, which is primarily designed for Cowork, Anthropic's agentic desktop application, and also works in Claude Code.